**Which sampling knobs still work on Claude Sonnet 5? I figured `top_k` was harmless, so I left it in my Claude API request body.**

`top_k` is rejected too. Claude Sonnet 5 answers with a 400 error when a request sets any one of the three sampling parameters: `temperature`, `top_p`, or `top_k`. Leaving a single one in place is enough to make the call fail.

The surprise is understandable, because the restriction is new for Sonnet-class models, and code written for earlier Sonnet releases may well carry these fields. When you migrate to Claude Sonnet 5, search your request-building code for all three names and delete them. If they were there to shape tone or variety, move that guidance into system-prompt instructions.